**Handover note: where billing tasks live in Claude Enterprise settings**

Anyone taking over billing for a Claude Enterprise organization will work mainly in two pages of Organization settings: Usage and Billing. What each page is used for depends on whether the plan is self-serve or sales-assisted.

**On a self-serve plan**

Two routine tasks are limited to Owners, Primary Owners, and custom roles with the Billing permission set to "Can manage". Confirm that you hold one of those roles first.

- *Buying usage credits* happens in Organization settings > Usage. Credits are the prepaid balance that self-serve usage draws from, and once setup is complete, additional credits can be purchased at any time.
- *Changing how the organization pays* happens in Organization settings > Billing. The accepted methods are credit card, debit card and ACH bank transfer, and you can switch between them at any time.

The two pages are easy to confuse: credits are bought under Usage, while the payment method is changed under Billing.

**On a sales-assisted plan**

There are no credits to buy, because usage is invoiced monthly in arrears. The payment method settings in Organization settings > Billing apply only to self-serve plans. The page is still useful for inspecting usage invoices. When an invoice shows "View detail" next to it, clicking that link breaks usage down by product and model, and you can download the result as a PDF or CSV.